**Which terms apply to Bentley's STAAD.Pro connector**

The Bentley Systems Terms of Use, published at www.bentley.com/legal/web-properties-terms-of-use, are the terms that a user is subject to when using Bentley's connector between Claude and STAAD.Pro. The condition is stated on the connector's page in the Claude marketplace, where it is listed as a plugin under the name OpenSTAAD MCP Server.